`{"type": "ephemeral", "ttl": "5m"}` and `{"type": "ephemeral", "ttl": "1h"}` are the two forms of the `caching` object accepted by the advisor tool in the Claude Messages API (beta). Either one enables prompt caching for the advisor model's own transcript across the calls an executor model makes to it within a conversation. The default, `null`, leaves that caching off.

```json
{
  "type": "advisor_20260301",
  "name": "advisor",
  "model": "claude-opus-5-6",
  "caching": {"type": "ephemeral", "ttl": "5m"}
}
```